Thinking titles, the status lines that stream while Claude reasons, are in beta on the Messages API through Amazon Bedrock's `bedrock-runtime` endpoint. Fourteen models are listed there without the warning about a rejected beta header: Claude Fable 5.2, Claude Mythos 5.2, Claude Fable 5.1, Claude Mythos 5.1, Claude Fable 5, Claude Opus 5.6, Claude Opus 5.5, Claude Opus 5, Claude Opus 4.8, Claude Opus 4.7, Claude Sonnet 5.6, Claude Sonnet 5.5, Claude Sonnet 5, and Claude Haiku 5.5. That warning, a possible 400 error for `thinking-display-titles-2026-12-01`, concerns Claude 4.6 and earlier models.